In detection, classification and retrieval evals where "none" is a legitimate result, a model that errors out on all inputs may tie with one that analysed each case and rightly found nothing. The tie arises when an empty response, crash, truncated stream or unparseable output receives the label meant for a stated negative like "there are no vulnerabilities in this code". An infra failure then masquerades as a substantive claim by the model. The eval-audit-and-sweep skill from Anthropic's "Picking the Right Model" workshop lists this as a specific and common conflation in its Phase 1 audit checklist, and asks that harness and grader keep the two cases apart.